**Q: If the agent picks the hostnames and paths that show up in the logs, what stops it from faking use of a rule in openshell-policy?**

The agent does choose the binary's path, the host and the request path. In the openshell-policy reference (anthropics/claude-quickstarts), these lines decide what `promote` keeps and what `shrink` removes, so the audit collector counts a line as use only when three checks pass:

- It parses strictly in `shorthand.py`: one event, no control characters, exactly one policy token placed last, and no spaces or brackets where the agent's text goes. The supervisor writes that token after everything the agent chooses.
- The rule it names belongs to that sandbox's current policy.
- For a connection, the binary is one the rule lists.

Any other line is dropped and never counts as use.